**Handoff memo to the front-end developer: chat window for the Claude support agent**

You are picking up the second of two integration steps for our customer support agent, which runs on the Claude API. Step one, the API wrapper that exposes the chatbot as an HTTP service, is with the back-end team. Step two is yours: a user-friendly web UI where customers interact with the Claude-powered agent.

**What arrives from the server.** The back end calls the Anthropic Streaming API, so a reply is produced as a series of text chunks. We have chosen Server-Sent Events (SSE) to pass them along. SSE lets a server stream responses to a client in real time, and it is what gives an LLM-backed chat its smooth, interactive feel.

**What the UI must do with it:**

1. Accept incoming chunks of text. Do not write the message component on the assumption that a reply comes as one finished string.
2. Render every chunk the moment it lands. The effect should resemble someone typing in real time.
3. Show the complete reply to a customer who leaves and returns. A streaming chatbot needs a mechanism that saves the full response, so please agree with the back-end team on how the saved text reaches the page.

**A test to run before sign-off.** Ask the agent for a long comparison of coverage options and watch the text grow as chunks arrive. Partway through, open another page of the site, then return to the chat. The whole answer should be there to read.